In the Claude Cookbook recipe "Using Haiku as a sub-agent", the Claude Haiku 5.5 sub-agents pull cumulative figures from Apple's earnings PDFs along with the three-month numbers. The sample Q4 report adds tables comparing full fiscal year 2023 with 2022, such as total net sales of $383,285 million against $394,328 million. The sample Q3 report adds nine-month year-to-date tables, where total net sales are $293,787 million versus $304,182 million for the prior-year period.